A docketing clerk is cautious about actions such as ordering a filing or setting up monitoring, and she wants to know whether a preview step exists for each. In the Bloomberg Law plugin for Claude, four actions have both a preview tool and an execute tool with matching names:

```
BLAW__docket_preview_alert_creation
BLAW__docket_execute_alert_creation

BLAW__docket_preview_filing_request
BLAW__docket_execute_filing_request

BLAW__docket_preview_track_creation
BLAW__docket_execute_track_creation

BLAW__docket_preview_update_dockets
BLAW__docket_execute_update_dockets
```

The four actions are alert creation, filing request, track creation, and docket updates. Alerts and tracks are the plugin's means of monitoring matters. Within a pair, the names differ only in the word preview or execute, so she can find the counterpart of any of these eight tools by swapping that word.